An operations manager at a machine shop notices three new private items among her artifacts after setting up Claude for Manufacturing, and wonders what they are. They are the plant's memory. The plugin, an unmaintained reference implementation in anthropics/claude-plugins-official, keeps it on three private pages. `Plant setup: <company>` carries the file `setup/plant-context.txt`. `Plant rates: <company>` carries `setup/plant-rates.txt`. `Open work: <company>` carries `setup/open-work.txt`, plus the `inquiries/` and `sourcing/` folders. Skills read and publish these pages with the artifact tools, which are `Artifact` in Claude Code and `mcp__claude-artifacts__*` in Cowork; either counts. If her setup or rates page is an older one, it may hold the file as `setup/plant-context.md` or `setup/plant-rates.md`, and a skill reads that version when the `.txt` file is not there.